Each question sent to a hobbyist's board-game rules bot carries a whole rulebook to the Claude API, and the hobbyist has little cash for finding out why answers lag. One idea is to stop running the current setup next to every candidate.

A measured latency search, which weighs changes on an eval, fits a small budget differently. It begins with whatever makes later runs cheaper; where input tokens dominate the cost of a run, as with the rulebook, that is caching. Next it shrinks the slice of tasks. The side-by-side baseline, the current setup, is never dropped.

When the money can't reach a final re-run, that is said at the start. The results are then directions with rough sizes: which are solid, which are hints, and what settling each would cost.